**Whose model calls are these?**

A travel-software company runs a separate self-hosted Claude Managed Agents deployment for each airline it serves. All of them send model calls through one model gateway, which passes the calls on to a provider. At the gateway, the traffic looks alike, and the operator has been guessing from timestamps.

To tell deployments apart, give each one its own value for a header under `inference.headers`. The header `x-tenant-id` is one example of a name to use. The company could set `x-tenant-id` to `airline-a` in one deployment and `airline-b` in another, then read that header at the gateway.

Other services that the deployments use need separation too. If they use a secret manager, where the server keeps the secret of each new vault credential instead of in the database, keep the deployments' secrets apart there as well.